Whether a Claude Managed Agents (beta) session is meant to read a mounted file or to reach an MCP (Model Context Protocol) server, its Python setup shares a common core. It names an existing agent, by plain ID or by ID plus version, points to an environment, and sets `async_tools` to `{"type": "enabled"}`. What differs is the extra argument: `resources` for files, `vault_ids` for MCP credentials. All of these go to `client.beta.sessions.create`.

```python
session = client.beta.sessions.create(
    agent={"type": "agent", "id": agent.id, "version": agent.version},  # or agent.id
    environment_id=environment.id,
    async_tools={"type": "enabled"},
    resources=[{"type": "file", "file_id": file.id, "mount_path": "/data.csv"}],
)
```